**Reviewing an automated Claude model upgrade**

*Tech lead here. Before a junior developer runs `/claude-api migrate`, I want to know: will we see reasons for the edits, and what's left for humans?*

You'll see the reasons. While the `migrate` subcommand of the `claude-api` skill edits code for the newer Claude model, it explains what it is changing and why. At the end it produces a checklist of things for your team to verify. That list typically covers three areas:

- integration tests
- prompts that control length
- new cost and rate limit baselines

Those checks are yours to carry out, so plan time for them after the edits land.